# Which QuickBooks option in Claude fits your situation?

Claude users in the United States may meet three related names: the Intuit QuickBooks plugin, the older QuickBooks connector, and the Intuit Accountant Suite plugin. Find your case below.

**You want Claude to work on your ledger.** Choose the Intuit QuickBooks plugin, available for all Claude plans on web and desktop, with some features depending on your QuickBooks plan. It differs from the older connector in three ways: it uses a new Intuit QuickBooks connector, it adds skills for common bookkeeping tasks, and it lets Claude both read and update your general ledger, the main record of your business's transactions. To get it, go to claude.ai/plugins, search for "QuickBooks," select "Intuit QuickBooks," and click "Add." Click "Finish setup" if you see it, then "Try in chat."

**You already use the older QuickBooks connector.** Add the Intuit QuickBooks plugin in the same way and sign in with your Intuit account.

**You use QuickBooks Labs.** Expect to sign in again.

**You are an accountant doing routine client work.** The Intuit QuickBooks plugin suits tasks such as categorizing transactions and reconciling statements.

**You use Intuit Accountant Suite.** It has its own, separate plugin, which is in beta in the United States. Add it by searching Plugins for "Intuit Accountant Suite."

**You are on a Team or Enterprise plan.** An Owner or Primary Owner needs to add the Intuit QuickBooks plugin and its connector before you can use them.